`generate_dataset()` is a Python function in the Claude Academy course "Claude with Google Cloud's Vertex AI" that asks Claude for prompt evaluation test cases. Its prompt states the purpose, shows an example array, limits the size of the tasks and sets the count at 3:

````python
def generate_dataset():
    prompt = """
    Generate an evaluation dataset for a prompt evaluation. The dataset will be used to evaluate prompts 
    that generate Python, JSON, or Regex specifically for AWS-related tasks. Generate an array of objects, 
    each representing task that requires Python, JSON, or a Regex to complete.
    
    Example output:
    ```json
    [
        {
            "task": "Description of task",
        },
        ...additional
    ]
    ```
    
    * Focus on tasks that can be solved by writing a single Python function, a single JSON object, or a single regex
    * Focus on tasks that do not require writing much code
    
    Please generate 3 objects.
    """
````